An IT technician at a design agency had for years dropped the company's Claude Code policy file into `C:\ProgramData\ClaudeCode` on every Windows laptop. After Claude Desktop updated, the policies in it seemed to have stopped applying.

The file is Claude Code's `managed-settings.json`, and the folder was the problem. Claude Desktop on Windows used to have a fallback that read the file from `C:\ProgramData\ClaudeCode`. Version v4.16336.0, released 2026-11-03, removed that fallback.

The file belongs in the one folder that Claude Code itself reads:

```
C:\Program Files\ClaudeCode\managed-settings.json
```

The technician should move the file there on each laptop and change the deployment script to target `C:\Program Files\ClaudeCode`, because a copy left only under `C:\ProgramData\ClaudeCode` is no longer read.